**`claude_code_managed_settings` (Compliance API settings update)**

`claude_code_managed_settings` reports that an organization's Claude Code managed settings were changed. It is listed in the `updates` array of a `ClaudeOrganizationSettingsUpdated` activity from `GET /v1/compliance/activities`. The contents of the settings are not returned: `previous_value` and `current_value` are always null. Three optional fields identify the change when they are present. `settings_uuid` identifies the settings, `previous_version` is the version number before the change, and `current_version` is the version number after it.